How much output does a single quiz cost to generate? The developer of a classroom trivia builder wants that number per quiz and has been estimating it by counting the characters that arrive while Claude's reply streams in. The estimate is a guess, and the Claude API reports a real figure in the stream itself.

A streamed response is a sequence of typed events. The one to watch for token tracking is `message_delta`, which carries message-level updates, including usage information and the `stop_reason`. In the TypeScript SDK, the loop over the stream can pick it out by type:

```typescript
const stream = client.messages.stream({
  model: "claude-opus-5-6",
  max_tokens: 64000,
  messages: [{ role: "user", content: "Write ten questions on volcanoes" }],
});

for await (const event of stream) {
  if (event.type === "message_delta") {
    console.log(`Output tokens: ${event.usage.output_tokens}`);
  }
}
```

The `content_block_delta` events bring the incremental content of the quiz, and `message_delta` is where the token usage is read.